Writing a recovery script, an automation engineer wants to detect when a stuck agent session was actually freed and to list which jobs were turned away. He also notices old sandboxes piling up. His host runs the openshell-policy reference from Anthropic's claude-quickstarts repository.

Its ARCHITECTURE.md lists all three as open points. `resume` exits 0 whether or not it freed anything, so the exit code cannot tell his script that it worked. Refusals other than a stop are not written to the ledger, the reference's record of proofs, decisions, stops and policy changes, so he will not find them there.

Sandboxes are never deleted. For the collector, which reads the OpenShell gateway's log stream, the document suggests that it could follow only running sandboxes and let go of a stream once a stopped one has drained.